**Runbook: preparing a CI pipeline for a repository that uses the Anthropic TypeScript SDK**

Work through these three checks before enabling jobs that build or test code depending on `@anthropic-ai/sdk`, the npm package that calls the Claude API from TypeScript or JavaScript.

**1. Compare tool versions against the supported floors.**

| Tool or runtime | Oldest supported version |
|---|---|
| TypeScript | 5.0 |
| Node.js | 20 LTS, and only releases that are not end-of-life (EOL) |
| Deno | v1.28.0 |
| Bun | 1.0 |
| Nitro | v2.6 |
| Jest | 28 |

Cloudflare Workers and Vercel Edge Runtime are supported deployment targets as well. A Node.js image with a number above 20 still fails this check if that release has reached end of life.

**2. Inspect the Jest environment.** The version number is only half of the Jest requirement. Suites that exercise the SDK have to run in Jest's `"node"` environment. The `"jsdom"` environment is not supported at this time, so a repository that runs its interface tests under `"jsdom"` should keep SDK tests out of that group.

**3. Decide how jobs authenticate.** With an API key, expose it to the job as the environment variable `ANTHROPIC_API_KEY`. The client reads that variable by default, which makes these two lines equivalent:

```typescript
const explicit = new Anthropic({ apiKey: process.env["ANTHROPIC_API_KEY"] });
const implicit = new Anthropic();
```

Find out what kind of key the pipeline was given. When it is a service account key or a personal key scoped to the organization, requests must carry the workspace ID in the `anthropic-workspace-id` header. API keys are not the only choice: the Claude API's authentication options also include Workload Identity Federation.